The night before a print deadline, a comic-book publisher's developer sees the lettering agent launching jobs that each start dozens of other agents, and she looks for one switch to stop that. On a self-hosted Claude Managed Agents server, these jobs are dynamic workflow runs, and `workflows.enabled` (environment variable `CMA_WORKFLOWS__ENABLED`) decides whether agents can start them. It is `true` by default.

Setting it to `false` reaches further than she expects. Agents that have workflows then can't start sessions at all, so the lettering agent would become unavailable for ordinary one-page requests as well. If her goal is smaller jobs rather than none, she can leave workflows on and lower a limit instead, such as `workflows.max_agents_per_run`, which caps how many agents one run starts in total and has a minimum of `1`.